# Reference: where Claude's parallel tool use is available

Parallel tool use is Claude's ability to request several tools in one response. No opt-in is needed, since it is the default: a response whose `stop_reason` is `tool_use` may carry more than one `tool_use` block in the same assistant turn.

## Platforms

The feature has stable status on each of these:

- Claude API
- Amazon Bedrock, including bedrock-runtime
- Claude Platform on AWS
- Claude Models on Google Cloud, Anthropic managed
- Claude Models on Google Cloud, Google managed
- Microsoft Foundry

## Models

| Family | Supported model IDs |
|---|---|
| Fable | `claude-fable-5-2`, `claude-fable-5-1`, `claude-fable-5` |
| Mythos | `claude-mythos-5-2`, `claude-mythos-5-1`, `claude-mythos-5`, `claude-mythos-preview` |
| Opus | `claude-opus-5-6`, `claude-opus-5-5`, `claude-opus-5`, `claude-opus-4-8`, `claude-opus-4-7`, `claude-opus-4-6`, `claude-opus-4-5-20251101` |
| Sonnet | `claude-sonnet-5-6`, `claude-sonnet-5-5`, `claude-sonnet-5`, `claude-sonnet-4-6` |
| Haiku | `claude-haiku-5-5`, `claude-haiku-4-5-20251001` |

## Observing the behavior

Support means that a model may make several calls in a turn. To see it happen with the Python SDK, define tools for weather and time, ask about both for two cities, and count the `tool_use` blocks in the reply. In the code, `client` is an `Anthropic()` instance, `messages` holds the question, and `tools` holds the two definitions.

```python
response = client.messages.create(
    model="claude-opus-5-6", max_tokens=1024, messages=messages, tools=tools
)
tool_uses = [block for block in response.content if block.type == "tool_use"]
if len(tool_uses) > 1:
    print("Parallel tool calls detected")
```

A count above one confirms that the model placed multiple calls in that response.